Before approving a colleague's Claude Code mod, Kwame reads through its source looking for hooks that sit at points where actions are gated, and he checks by eye whether each one handles errors. It is slow work, and he would prefer to script it.

The `claude plugin validate` command does the listing for him. As of Claude Code 2.1.290 (October 5, 2026), it lists each hook that a mod registers at a gating site and states whether that hook has a `.catch`. With the `--json` flag, the same information is reported under the name `gatingHooks`.

Kwame runs `claude plugin validate` for a readable list during review. For his script, he adds `--json`, reads `gatingHooks` from the output, and flags any hook reported without a `.catch` so that its author can take another look.